Before a change is pushed for review, three commands should be run on the committed work:

```bash
bun test
bun run typecheck
bun run format:check
```

That work belongs on a fresh branch taken from `main`, made for example with `git checkout -b feature/your-feature-name`. After the push and the opening of a pull request, two tasks remain: confirming that every CI check passes and asking maintainers for a review. This is the route by which contributions reach Claude Code Action in the anthropics/claude-code-action repository.